A developer building a release-notes assistant wants it to read issues on GitHub. So far she has copied issue text into prompts by hand, and she is about to write custom wrapper code for every outside service the assistant might touch.

The MCP connector in Claude Managed Agents (beta) fits this job. It connects Model Context Protocol (MCP) servers to an agent, giving the agent access to external tools, data sources, and services through one standardized protocol. She declares the server when creating the agent and adds a matching toolset, shown here with the Python SDK:

```python
agent = client.beta.agents.create(
    name="Release Notes Assistant",
    model="claude-opus-5-6",
    mcp_servers=[
        {"type": "url", "name": "github", "url": "https://api.githubcopilot.com/mcp/"},
    ],
    tools=[
        {"type": "agent_toolset_20260401"},
        {"type": "mcp_toolset", "mcp_server_name": "github"},
    ],
)
```

Credentials for the server come later, when a session is created.